A junior developer is writing a small helper that fetches the secret for one of several tunnels. Her team calls them by nicknames in chat, and she is unsure what the request needs in order to pick the right one.

The Reveal Tunnel Token endpoint of the Claude API's Tunnels API identifies the tunnel through a single path parameter, `tunnel_id`. It is a string holding the tunnel's ID, which has the form `tnl_...`. The ID goes directly into the URL:

```
POST /v1/tunnels/{tunnel_id}/reveal_token
```

Her helper therefore accepts the `tnl_...` ID and substitutes it for `{tunnel_id}`. The response holds the connector token, which is a credential. Since the Tunnels API is in research preview, she adds the `anthropic-beta: mcp-tunnels-2026-06-22` header and allows for changes without a deprecation period.